An internal IT helpdesk agent built on Claude Managed Agents needs two reactions from a single notification URL. Employees should be told when their session goes idle, and the on-call engineer should be paged when a vault credential fails to refresh.

One Managed Agents webhook handler covers both, provided the endpoint is subscribed to both event types. Payloads hold only the event type and resource IDs, so the handler switches on `event.data.type` and uses the ID field named for that resource. The generic `data.id` field is deprecated.

With the Python SDK, after `client.beta.webhooks.unwrap()` returns the verified `event`:

```python
data = event.data
match data.type:
    case "session.status_idled":
        session = client.beta.sessions.retrieve(data.session_id)
        notify_user(session)
    case "vault_credential.refresh_failed":
        alert_oncall(data.vault_credential_id)
```

`notify_user` and `alert_oncall` are the team's own functions. The handler then returns a 2xx status, such as 204, to acknowledge the delivery.